**`Traces.ContentMode` on `AnthropicClient` (C#)**

`ContentMode` is the setting that makes the Anthropic C# SDK record content in its OpenTelemetry traces of Claude API calls when it is given the value `OpenTelemetryContentMode.Content`. It sits two levels down in the client's options, inside `Traces`, which is itself inside `OpenTelemetry`, and it is assigned when the client is created. The `OpenTelemetryContentMode` type comes from the `Anthropic.Core` namespace.

```csharp
using Anthropic;
using Anthropic.Core;

AnthropicClient client = new()
{
    OpenTelemetry = new() { Traces = new() { ContentMode = OpenTelemetryContentMode.Content } },
};
```